Before the first graded run of a Claude-powered used-car listing checker, its two founders argue about folders. One wants a fresh convention that leaves room for later rounds of improvement. The other prefers the layout from their previous project.

For an eval starting fresh, the default output directory is:

```
.claude/hillclimb/<flow>/baseline/
```

If they later run the hillclimb loop, which iterates on the app, it adds `v1/`, `v2/` and further siblings under the same parent. The second founder's preference is also acceptable, since an existing results layout that a team likes can stay. The condition is on content: each case must carry its full transcript, `usage`, cost and grade, and all four must come from the same model call.